**After a user finishes OAuth inside the Zoom client, my understanding is that the app receives a code rather than a token, and the backend does the swap. Is that correct?**

That is correct. In the Zoom Apps SDK, the `onAuthorized` event fires when In-Client OAuth authorization has completed. The events reference in the partner-built Zoom plugin for Claude shows that its event object provides `code` and `state`, and that the app sends the code to its backend for token exchange.

```javascript
zoomSdk.addEventListener('onAuthorized', (event) => {
  const { code, state } = event;
  // Send code to backend for token exchange
});
```

For this subscription, `onAuthorized` must be included in the `capabilities` array passed to `zoomSdk.config()`, and the listener is registered after that call succeeds.